**Channel watches in Claude Tag**

A channel watch has Claude Tag (Claude in Slack) monitor Slack channels you don't follow and post what's relevant in your own channel:

```text
@Claude watch #product-announce, #eng-announce, and #design-announce. Once a day, post here anything relevant to the billing migration. Skip days with nothing.
```

The prompt names both the channels and the topic, which keeps the watch useful. Its last instruction, to skip empty days, keeps your channel readable.